Which model does our agent turn to for a second opinion? Daniel, who keeps the model inventory at a game studio, needs that answer for a Claude Managed Agents agent that triages bug reports.

The Anthropic Terraform provider (public beta) exposes it through the `anthropic_beta_agent` data source. The attribute `multiagent.multiagent_20261001.advisor` says whether the session's primary thread can consult an advisor model. Its `enabled` block contains a single read-only attribute, `model`, a String holding the advisor model id. The sibling `disabled` block has no attributes.

For an agent whose advisor is enabled, Daniel reads the id like this:

```hcl
data "anthropic_beta_agent" "triage" {
  agent_id = var.agent_id
}

output "advisor_model" {
  value = data.anthropic_beta_agent.triage.multiagent.multiagent_20261001.advisor.enabled.model
}
```

This value is separate from the top-level `model.id`, which names the model that powers the agent itself.